A junior developer named Tomás needs to block one domain for his agent's shell commands and assumes he must fill in every network field first. In the Python Agent SDK he doesn't. `SandboxNetworkConfig`, the value of the `network` key in the sandbox settings, is a `TypedDict` declared with `total=False`, which makes every key optional:

```python
class SandboxNetworkConfig(TypedDict, total=False):
    allowedDomains: list[str]
    deniedDomains: list[str]
    allowManagedDomainsOnly: bool
    allowUnixSockets: list[str]
    allowAllUnixSockets: bool
    allowLocalBinding: bool
    allowMachLookup: list[str]
    httpProxyPort: int
    socksProxyPort: int
```

Tomás can pass a dictionary holding only the key he cares about, such as `"network": {"deniedDomains": ["example.com"]}`, and leave the other eight out. The key names are camelCase even in Python. They take effect for sandboxed Bash commands when `enabled` is `True` in the surrounding `SandboxSettings`.